# Design note: one `pluginConfigs` shape for marketplace and built-in Claude Code plugins

Claude Code uses a single settings key, `pluginConfigs`, for the non-sensitive options of both marketplace plugins and built-in plugins. The plugin ID tells them apart. A marketplace plugin has an ID such as `deployer@acme-tools`, while a built-in plugin's ID carries the `@builtin` suffix.

## Structure

| Level | Contents |
| :- | :- |
| Top-level keys | Plugin IDs |
| `options` | Option names, each mapped to a string, number, Boolean, or array of strings |
| `mcpServers` (optional) | Per-server user configuration values in the same shape |

## Reading a path

The Project instructions setting decides whether Claude Code reads `AGENTS.md` files, and a built-in plugin owns it. Its location is:

```
pluginConfigs["cc-plugin-agents-md@builtin"].options.instructionFiles
```

Taken from left to right, the path names the settings key, then the plugin ID `cc-plugin-agents-md@builtin`, then the `options` field, and finally the option `instructionFiles`. A marketplace plugin's option follows the same pattern, with `deployer@acme-tools` in the ID position and a name such as `api_endpoint` at the end.

## A renamed ID

Versions of Claude Code before v2.1.285 identified this plugin as `agents-md@builtin`. Later versions look under both `agents-md@builtin` and `cc-plugin-agents-md@builtin`, which means that a settings file written under the older ID is still read. A script that inspects user or managed settings for `instructionFiles` should check both IDs, since the entry can sit under either one.